A shorter weekly digest from `/reg-feed-watcher`, which sweeps regulator feeds in the regulatory-legal plugin, is the result of a tighter materiality threshold. Items that fall below the new threshold no longer appear in the digest, yet they remain searchable. Claude is to explain this consequence before confirming the edit, according to the plugin's customize skill in Anthropic's claude-for-legal repository on GitHub.